# Code review: trimming history in a conversation with async tools

This Python code, working on plain dictionaries, manages state for a Claude API agent that uses async tools. A slow custom tool call gets a running result (`"status": "running"`) first and late results afterward.

```python
def record(messages, response):
    messages.append({"role": "assistant", "content": response["content"]})

def on_final_result_sent(job, messages, tools):
    drop_call_and_first_result(messages, job.tool_use_id)
    tools[:] = [t for t in tools if t["name"] != job.tool_name]

def on_output(job, text):
    job.pending.append(text)
```

**`record` stores everything.** A response that ends the turn while a call runs can have `content` with no blocks. Add a check and skip such a response. The API would accept it with the late result following, so no error reveals the problem, but Claude might then call `wait` and not report the result.

**`drop_call_and_first_result` runs too early.** The final late result is still in `messages`. As long as `messages` hold a later result of a call, the call and its first result have to stay, even though the call has ended. While a call is running the rule is stricter: the call and all of its results stay.

**Filtering `tools` breaks the next request.** The definition must appear in every later request of the conversation, including after the call has ended, or the request returns a 400 error. If the aim is to keep Claude from using the tool again, do it through mid-conversation tool changes.

**`on_output` never closes.** Once the final result has gone out, the call gets nothing more. Discard output that shows up afterward instead of queueing it.

**One more note.** Whatever `job.pending` holds is tool output. Handle it as untrusted when it's sent as a late result, and don't treat a repeated job ID as a reason to trust it.